anthropic-partners.skilljar.com is the training site for companies in Anthropic's partner program, and the shutdown of Anthropic's old course site, anthropic.skilljar.com, doesn't affect it. Learners whose company set them up on anthropic.skilljar.com are in a different position. They should import their own history into Claude Academy before that site closes in early December, and check with whoever runs their training program about anything else the company arranged there.